New data categories collected from children, new disclosures to third parties, and a changed mechanic for verifiable parental consent are the changes flagged for an operator whose service is directed to children under 13. They are measured against the direct notice to parents plus the online notice under 16 C.F.R. § 312.4. This check switches on when COPPA is in the configured regulatory footprint, and it is carried out by the sweep of the policy-monitor skill, found in the privacy-legal plugin of Anthropic's claude-for-legal repository.